**Usage that isn't counted under a project**

Tagging a chat or session doesn't place its usage in a project if it ran outside one. Certain products record no project at all. Most usage that predates your organization's access to reporting by project isn't attributed either, and neither is some usage that was unassigned at the time even though its session has a project. When a Usage and Cost Analytics API report groups by both project and project tag, a beta feature, this usage lands in a row with no project ID.